**`invalid_request_error` on zero-token Claude API requests**

`invalid_request_error` is what the Claude API returns when a `max_tokens: 0` request, used for prompt cache pre-warming, includes a setting that implies output. A zero-token budget cannot produce that output, so any one of these triggers the rejection:

- `stream: true`
- extended thinking, enabled with `thinking.type: "enabled"`
- structured outputs, set through `output_config.format`
- `tool_choice` set to `{"type": "tool", ...}` or `{"type": "any"}`